Knowing that an upload is named `report.pdf` isn't enough to fetch or remove it, because the Claude Files API methods that act on one file are addressed by ID. In TypeScript, a listing reveals that ID, which looks like `file_011CNha8iCJcU1wXNR6q4V8w`, as `f.id`. The string then goes straight into `client.files.download`, `client.files.delete` or `client.files.retrieveMetadata`. SDK 0.119.0 or later is the minimum, no beta header is sent, and the API doesn't run on Amazon Bedrock or Google Vertex AI.

```typescript
import Anthropic from "@anthropic-ai/sdk";

const client = new Anthropic();
for await (const f of client.files.list()) {
  if (f.filename === "report.pdf") {
    await client.files.delete(f.id);
  }
}
```